The effort scale in the seo-ai-visibility audit checklist, part of Anthropic's Small Business plugin, sorts website fixes into three sizes. Small effort means one file or one field, done in under an hour. Medium effort means a page rewrite or a batch of edits. Large effort is structural work: new pages, a template change or a developer. Effort is one of the two axes on which the checklist scores findings, the other being impact.